**Q: I work in enterprise integration and I'm curious: what systems problem was TELUS trying to solve with AI in the first place?**

The problem was fragmentation. According to Anthropic's customer story, TELUS operates hundreds of specialized and vastly different technology systems, and that fragmentation initially created barriers to innovation and collaboration.

Justin Watts, Distinguished Engineer at TELUS, compared the situation to orchestrating "a symphony where each musician speaks a different language." Before generative AI, he said, connecting those systems required complex custom integrations that were "prohibitively expensive and time-consuming." In his account, AI now serves as a "universal translator" between systems, understanding their different languages and creating connections that were not possible before. Watts said this had eliminated silos and changed how TELUS teams collaborate and share information.